An engineering director, Kofi, faced pressure from two sides. Developers wanted Claude Code immediately, while his leadership wanted to know who would control the add-ons and how generated code would be checked. He needed an opening plan that both groups could accept.

Anthropic suggests a starting position in its May 14, 2026 article on Claude Code in large codebases. A large organization begins with three things: a defined set of approved skills, required code review processes, and limited initial access. Skills are packaged instructions for specific task types that load on demand. The organization then expands as confidence builds.

Anthropic offers this as a way to address governance questions early, including who controls available skills and plugins and whether AI-generated code gets the same review as human-generated code. Kofi's plan would list the approved skills, require review, and admit a limited first group of developers.